An engineer planning a Claude integration for a Java backend may list three wishes: send requests to the Claude API, use tools through annotated classes, and adopt the Agent SDK. The first wish is met by the Java SDK. The second is met by the same SDK, with the condition that annotated-class tool use is in beta. The third cannot be met in Java for now, because the Agent SDK is not yet available for that language.